Among the status results a platform acts on for a zero data retention (ZDR) customer, one leads to taking the eligibility mark off the user profile. In that case ZDR stops, the mark is removed, and the customer is served from then on as a customer without Enterprise Frontier Safeguards (EFS). The status lives under an EFS field because ZDR and EFS share the mark, and the value that triggers all three actions is `rejected` in `programs.efs.status`.